Pool technicians text a maintenance assistant about chemical dosing. Its Python code calls Claude Fable 5.2 through `client.messages.create`, and the developer wants Claude Opus 4.8 to take over whenever a question is refused.

Server-side refusal fallbacks on the Claude API do this. The feature is in beta, so the call moves to the beta namespace and gains a beta header and a `fallbacks` list:

```python
import anthropic

client = anthropic.Anthropic()
response = client.beta.messages.create(
    model="claude-fable-5-2",
    max_tokens=16000,
    betas=["server-side-fallback-2026-07-01"],
    fallbacks=[{"model": "claude-opus-4-8"}],
    messages=[{"role": "user", "content": "How do I shock a cloudy pool?"}],
)
```

This array form also accepts `server-side-fallback-2026-06-01`; any other `server-side-fallback-*` value returns a 400. The parameter is rejected by the Batches API, unavailable on Amazon Bedrock, Vertex AI and Microsoft Foundry, and not listed for Claude Platform on AWS. On those cloud platforms, register `BetaRefusalFallbackMiddleware` on the client instead.